**Just added a seat to our Claude Team plan. When do the extra API credits kick in?**

Expect them in the next cycle. Claude Team plans include monthly credits for the Claude API, pooled across all seats into one balance, and that pool follows your seat count. It is calculated from the seats on your plan each time credits are deposited, so a seat you add today is counted at the next deposit and increases that cycle's credits. For example, a team receiving $260 a month that adds one Premium seat would get $360 in the following cycle. The pool is capped at $500 a month, so an added seat can't raise it past that amount.